Mid-conversation system messages in the Claude Messages API are eligible for zero data retention (ZDR). The feature lets a developer append a `role: "system"` message to `messages` so that a new instruction applies from that point in the conversation. The eligibility carries one qualification: restrictions apply to Covered Models. The relevant endpoint is `/v1/messages`.